**Coverage of the RBAC Group managed settings list**

`GET /v1/organizations/claude_code/managed_settings/rbac_groups` has two coverage rules. First, an RBAC Group that has been deleted still appears in the list as long as it has Claude Code managed settings. Second, the default settings are left out of the response. The list is therefore not limited to groups that currently exist. This endpoint is in the Claude Code Managed Settings API, a beta available only to Claude Enterprise organizations.